**Recipe: freeing a purchased seat in a Claude Enterprise organization**

Goal: take a departed employee out of a Claude Enterprise (claude.ai) organization with the Admin API and the Python SDK, so that their seat returns to the pool. You need an Enterprise Admin API key in `ANTHROPIC_API_KEY` with `read:members` for the lookup and `write:members` for the removal.

1. Find the person. Without a filter, `GET /v1/organizations/users` puts the most recently added members at the top, so a long-serving employee appears late in the list. Pass `email` instead. Letter case doesn't matter to the filter, and it tolerates common variants of an address: `jane+hiring@example.com` matches `jane@example.com`. If you stored the ID earlier, `client.organization.users.retrieve("user_01AbCdEfGhIjKlMnOpQrSt")` returns that one member directly.
2. Check the role. The API can't remove or change anyone who holds `owner`, `membership_admin` or `primary_owner`. Those administrative roles are handled in claude.ai organization settings.
3. Remove the member.

```python
import anthropic

client = anthropic.Anthropic()

users = client.organization.users.list(email="jane@example.com")

for user in users:
    print(f"{user.id}: {user.email} ({user.role})")
    if user.role in ("user", "managed"):
        removed_user = client.organization.users.remove(user.id)
        print(f"id: {removed_user.id}")
```

The `remove` call sends `DELETE /v1/organizations/users/{user_id}`. On success the body confirms which member is gone:

```json
{
  "type": "user_deleted",
  "id": "user_01AbCdEfGhIjKlMnOpQrSt"
}
```

Any purchased seat that the person occupied goes back to the organization's pool.

The recipe doesn't apply where an identity provider manages membership through SCIM. In that setup the `DELETE` request returns 400, and the identity provider is the only place where the member can be removed.